**Solve Intelligence: patent work inside Claude**

Solve Intelligence is a plugin listed in the Claude marketplace. Its tagline is "Search, draft, and chart patents", and its purpose is to connect Claude to Solve Intelligence so that a person can carry out patent workflows directly in Claude. The marketplace listing describes the plugin along two lines: the material it can search, and the tasks a user can ask Claude to perform.

*What can be searched.* According to the listing, search extends across four kinds of material. The first is patent and non-patent literature. The second is legal texts and case law. The third is SEP technical standards, and the fourth is the open web. Patents are therefore only one part of the stated coverage, which also takes in legal material, technical standards and web content.

*What can be requested.* The listing names four kinds of request that users can put to Claude once the plugin is connected:

1. Finding prior art or infringing products.
2. Conducting legal research.
3. Mapping claims to standards.
4. Analysing or drafting patent documents.

The two lists share some vocabulary. Legal research appears among the tasks, and legal texts and case law appear among the searchable material. Standards are both something to search and the thing that claims are mapped to. The tagline's words "search" and "draft" also recur in the longer description, which speaks of searching across the four kinds of material and of drafting patent documents. All of these capabilities are stated as the listing's own description of the Solve Intelligence plugin.